`AnthropicAwsClient` is the Anthropic C# SDK client for Claude Platform on AWS. It comes from the `Anthropic.Aws` NuGet package and is available in beta. The workspace ID can be supplied in two ways: set `WorkspaceId` on the client, or set the `ANTHROPIC_AWS_WORKSPACE_ID` environment variable. Amazon Bedrock uses a different package, `Anthropic.Bedrock`.

```bash
dotnet add package Anthropic.Aws
```